`toFile` is a helper exported by `@anthropic-ai/sdk`, the Claude TypeScript SDK, and it prepares the `file` argument of a Files API upload. Here it receives a read stream, `undefined`, and an options object with the file's type. The awaited result goes to `client.files.upload` (SDK 0.119.0 or later, no beta header), which returns an object holding `id`, the file ID, and `size_bytes`.

```typescript
import Anthropic, { toFile } from "@anthropic-ai/sdk";
import fs from "fs";

const client = new Anthropic();

const uploaded = await client.files.upload({
  file: await toFile(fs.createReadStream("report.pdf"), undefined, {
    type: "application/pdf",
  }),
});

console.log(`File ID: ${uploaded.id}`);
console.log(`Size: ${uploaded.size_bytes} bytes`);
```